"What is actually in this store?" asks Tomás, a support engineer who has inherited a colleague's project and wants to see its saved entries before changing anything. The Memories (Amazon Bedrock) beta API on the Claude platform answers that with List Memories, which lists the memories in a memory store through a GET request:

```
GET /anthropic/v1/memory_stores/{memory_store_id}/memories
```

Tomás puts the store's ID in place of `{memory_store_id}`. He notices that his colleague's code already contains this exact path in the function that adds memories, and that is expected. Listing and creating share one path, and the HTTP method tells them apart: GET lists the memories, while POST creates a memory. He can reuse the path string as long as he sends GET.